**Zoom Video SDK, Windows, live captions: what's the basic sequence?**

There are three steps, as laid out in the "Live Transcription" example of the partner-built Zoom plugin in Anthropic's knowledge-work-plugins repository.

1. Enable transcription by calling `startLiveTranscription()`.
2. Receive captions through the `onLiveTranscriptionMsgInfoReceived()` callback.
3. Display or process the text.

In the example, the callback is overridden in a class derived from `IZoomVideoSDKDelegate` and forwards each caption to a `TranscriptionManager` object, held in `m_transcription`, which handles the third step:

```cpp
void onLiveTranscriptionMsgInfoReceived(ILiveTranscriptionMessageInfo* info) override {
    m_transcription->OnMessageReceived(info);
}
```